**Q: Spec sheets for language models always mention the size of the context window. In practice, what changes when it's bigger or smaller?**

The context window is the amount of text a language model can look back on and reference while it generates new text, a kind of "working memory." Its size affects what input the model can handle. With a larger window, the model can process and respond to prompts that are longer and more complex. A smaller window might limit it in two ways: handling long prompts, and maintaining coherence over an extended conversation. When building on the Claude API, think about both the length of your prompts and how long your conversations tend to run.